**Decision Guide: Which Platform Supports Agent Skills for Your Architecture?**

Agent Skills bundle instructions and optional scripts that Claude loads when they are relevant. Since they are available on every Claude model, the decision turns on platform, API and data handling.

**Do you need Managed Agents?** Choose the Claude API, Claude Platform on AWS, or Claude Models on Google Cloud (Anthropic managed). On these three, Skills are available in Managed Agents as well as in the Messages API, with all models.

**Are you building on Microsoft Foundry?** Skills are offered there through the Messages API for all models, under two conditions. The deployment has to be of the Hosted on Anthropic kind. In addition, Foundry does not support the endpoint that downloads a skill version, `GET /v1/skills/{skill_id}/versions/{version}/content`, so any tooling that depends on that call needs another design.

**What data handling applies?** Agent Skills are eligible for neither zero data retention (ZDR) nor HIPAA. Skill data is kept under the standard retention policy. Both statuses apply to `/v1/skills` and to `/v1/messages` requests that use `skills`.

| Platform | Skills availability | Models |
| --- | --- | --- |
| Claude API | Messages API, Managed Agents | All |
| Claude Platform on AWS | Messages API, Managed Agents | All |
| Claude Models on Google Cloud (Anthropic managed) | Messages API, Managed Agents | All |
| Microsoft Foundry (Hosted on Anthropic deployments only) | Messages API | All |